**Can I just delete the Argo CD Application to remove one install of a Claude Enterprise MCP tunnel?**

Deleting the Application is the final part of the stop step, and three things come before it. Turn off automated sync first. Then scale the deployment down and wait for the pods to go, using the Helm commands without `helm uninstall`:

```bash
kubectl -n mcp-tunnel scale deployment/mcp-tunnel --replicas=0
kubectl -n mcp-tunnel wait --for=delete pod --timeout=330s \
  -l app.kubernetes.io/instance=mcp-tunnel,app.kubernetes.io/component=gateway
```

If the wait times out, inspect `kubectl -n mcp-tunnel get pods` for a stuck pod before rerunning. Once the pods have gone, delete that install's Application. An install managed with `kubectl apply` uses the same two commands and ends by deleting the resources in its manifests from the cluster. Replace `mcp-tunnel` if your install has another name.